Before an asset-comps analysis is submitted, Claude confirms that disagreements between sources have been acknowledged and resolved, and that each URL works and leads to a specific page rather than a homepage. It also checks that endpoint and efficacy data link to trials or publications, that approval dates and timelines carry citations, that each therapy in development has a cited stage and trial ID, and that each quantitative claim is tied to its specific source. These six checks form the checklist in `asset-comps/references/04-writing-style.md` in Anthropic's anthropics/life-sciences repository.